When a Claude plugin executes commands on your computer during a Claude Code session or a Cowork session running on that machine, its agents and hooks are components able to do so. An ordinary chat conversation ignores these two component types. The exception is the unified Claude experience, the combination of chat and Cowork, where a conversation doesn't leave a plugin's agents and hooks out.